An account executive keeps finding new meetings on his calendar and walking into them with five minutes of hurried background reading. He would like the homework waiting for him without having to request it.

One of the agents that OpusClip planned addresses that situation. OpusClip is an AI video clipping platform, and its B2B revenue team builds its tools with Claude Code. The team was building toward a pre-call research agent that listens for new calendar events and drops a brief into the meeting 12 hours before it happens. The trigger is the calendar event itself, so no one has to run a slash command. That design follows OpusClip's stated next step in its Claude Code case study: moving from on-demand workflows to proactive agents. The agent was described there as under construction, alongside a reply-triage agent and an account-health watcher.